**The inject-then-delete reminder pattern**

Inject-then-delete is the habit of adding a reminder to one Claude API request and removing it from the transcript on the next. The removal edits history that was already sent, which invalidates the prompt cache. There are two replacements. With the beta header `mid-conversation-system-clear-at-2026-08-21`, on models that support mid-conversation system messages such as Claude Opus 5.5, send a turn-scoped system message with `clear_at: "next_user_message"` and leave it in the transcript. Without the beta, append a text block after the `tool_result` blocks in the user message and keep every earlier copy.